**The three building blocks of an MCP server**

Tools, resources and prompts are the three building blocks through which a Model Context Protocol (MCP) server provides functionality. A different party controls each one. The model controls tools, which are functions that the server runs. The application controls resources, which are read-only data sources for context. The user controls prompts, which are pre-built instruction templates.